The subpoena-triage skill in the litigation-legal plugin of Anthropic's claude-for-legal repository declares when it should be used. Its triggers are a user saying "we got a subpoena" or "served with a subpoena", or a user sharing a subpoena, a CID (civil investigative demand) or a third-party document request to evaluate. The skill's frontmatter gives this argument hint, covering the path to the subpoena and a custom slug:

```yaml
argument-hint: "[path-to-subpoena] [--slug=custom-slug]"
```